Two things happen once and one thing repeats when you drive Claude's tool use yourself in Go. The one-time setup builds a client and seeds the conversation with a user message holding a text block. The repeated part is an API call inside a `for` loop, made with the model `claude-opus-5-6`, a limit of 16000 tokens, the current history and the tool list. The Claude Go SDK method for that call is `client.Messages.New`.

```go
// once
client := anthropic.NewClient()
messages := []anthropic.MessageParam{
    anthropic.NewUserMessage(anthropic.NewTextBlock("Add 40 and 2.")),
}

// on every iteration of the for loop
resp, err := client.Messages.New(ctx, anthropic.MessageNewParams{
    Model: "claude-opus-5-6", MaxTokens: 16000, Messages: messages, Tools: tools,
})
```